**The `cwd` option in the Claude Agent SDK (TypeScript)**

`cwd` is the `query()` option that sets the working directory in which a Claude Agent SDK agent runs. The directory has to exist before the agent starts. If "ENOENT" errors appear when the SDK spawns its Claude Code subprocess, the fix is to make sure that the `cwd` directory is there. In the SDK's Hello World example the working directory is `agent`, and this command creates it:

```bash
mkdir -p agent
```